**Organization plugin and custom connector**

An organization plugin, together with a custom connector, is how a developer distributes a Claude plugin built for their own organization without a public listing. This pair takes the place of the Claude directory as the distribution route. The design decisions don't change: the developer still chooses whether to include an MCP connector, skills, commands, agents, or interactive UI.